The payroll-prep skill in Anthropic's small-business plugin tells Claude to report plainly after posting payroll. The report covers what was posted, how much was allocated to jobs versus unallocated, and whether the entry balances and matches the payroll provider's debit. The skill's example reads:

> Posted to QuickBooks, March 20: USD 9,840 wages, USD 812 employer taxes, USD 10,652 cash.
> USD 7,210 allocated across four jobs, USD 2,630 unallocated.
> Entry balances and matches the Gusto debit.

If any of those three fails to line up, Claude says so openly and does not smooth it over.